Kwame, a platform engineer at a nonprofit, wants to see and approve every change before anything new appears in his repository. He's about to use the Champion Kit plugin for Claude Code and needs to know which mode gives him that.

The plugin's instructions say to ask before writing a file, such as a `CLAUDE.md` line, a skill or `ai-maturity-report.html`. Those are instructions in the plugin, though, and in auto mode or accept-edits mode Claude Code itself won't stop the write.

The Champion Kit README allows both Manual mode (`default`) and accept-edits mode for running the plugin, but only Manual mode gives a prompt for every write. Kwame therefore uses Manual mode.